Existing transparency-log tooling can parse the checkpoints, tiles and proofs of the Access Transparency transparency log (beta, Compliance API) because the log is served in open formats. A client for that standard which supports ECDSA note keys can compute inclusion and consistency proofs from hash tiles, though a generic one needs a thin wrapper to send the `x-api-key` and `anthropic-version` headers. The two specifications behind the log's tiles, entry bundles and checkpoints are C2SP tlog-tiles, at https://c2sp.org/tlog-tiles, and C2SP signed note, at https://c2sp.org/signed-note.